**Auto mode on Claude apps gateway sessions**

Auto mode in Claude Code is available through the Claude apps gateway for supported models, and some of those models need particular Claude Code versions on the developer machine. Its server-side checks work too, because the self-hosted gateway forwards what the upstream model provider needs to check actions. Before v2.1.207, gateway sessions required this setting for auto mode, which could be delivered through the managed policy `env` block:

```
CLAUDE_CODE_ENABLE_AUTO_MODE=1
```